Hand-building infrastructure is normal for the two engineers behind an aquarium-maintenance assistant. To keep Claude data in their own AWS account, they begin sketching a bucket, a key and some access roles, borrowing lines from the YAML shown in Anthropic's documentation.

Enterprise Frontier Safeguards (EFS) already supplies this as a CloudFormation template, `customer-bucket-setup.yaml`. A single stack creates one Amazon S3 bucket for retained data, transcripts and review files, the KMS key that encrypts it, and seven roles that Anthropic assumes.

The version to deploy is the file that the Claude Console gives, unchanged. The copy in the documentation exists for reading: it has the placeholder `o-xxxxxxxxxx` where Anthropic's AWS organization ID belongs, and a setup made from it fails "Test setup". The engineers can study each role's policy there, but they should neither deploy that copy nor lift a trust policy from it.